**An instruction that used to help**

"Always use your tools and check everything thoroughly" might have been a useful line in a system prompt for an earlier Claude model. Carried over to a Claude 4.6 model, the same line can backfire, because these models are already more proactive and might overtrigger on it. Look through the prompt for wording that urges more thoroughness or heavier tool use and tone it down. Lines of this kind go by the name anti-laziness prompting.